**I know there's a beta flag for Managed Agents, but I can never remember the exact string. What version and beta values go with archiving an agent?**

Anthropic's example requests for the Archive Agent endpoint (`POST /v1/agents/{agent_id}/archive`) pair these two headers:

```
anthropic-version: 2026-10-21
anthropic-beta: managed-agents-2026-04-01
```

Watch the dates, because they differ. The API version value is `2026-10-21`, while the Managed Agents beta name ends in `2026-04-01`. The same pair appears in all three examples for this beta endpoint: the direct Claude API call to `api.anthropic.com`, the Claude Platform on AWS call, and the Google Cloud (Anthropic managed) call. Those examples differ in host and authentication and keep these two header values unchanged.